A smart-home app turns spoken commands into device actions with Claude Haiku 5.5. On a refusal, its code swaps in Claude Sonnet 5.5 and resends the same request body, which the second model rejects.

A fallback model validates a developer's own retry as it would any request, so fields that depend on the model need a check. Here the app forces a tool call. Claude Haiku 5.5 accepts forced tool use and Claude Sonnet 5.5 rejects it, so the retry has to go without it.

Three more settings belong in the same review:

- `model` must be the fallback model's ID on the platform that the app uses.
- `output_config.effort` must be one of the fallback model's effort levels.
- Async tools can be used only if the fallback model supports them.

Since Claude Haiku 5.5 has no fallback credit, this retry carries no token.